**Installing dependencies for "Tool search with embeddings"**

The Claude Cookbook recipe "Tool search with embeddings" installs four Python packages from a notebook cell:

```python
%pip install --only-binary :all: -q anthropic sentence-transformers numpy python-dotenv
```

The `--only-binary` flag avoids build issues with pythran, and `-q` keeps the installer from printing too much to stdout. The packages are `anthropic`, `sentence-transformers`, `numpy` and `python-dotenv`. After the command runs, the notebook kernel may need a restart before the updated packages can be used.